**I've been working through the Claude Managed Agents guides and now need to deploy on Amazon Bedrock. Same product, so I can follow them step for step, right?**

Not safely. The general Claude Managed Agents guides are written for the Claude API, and the beta on Amazon Bedrock, which AWS operates, departs from them in places. Check the Bedrock differences before you apply any instruction from those guides.

A few examples show how far the differences go. On Bedrock a new agent needs an inference profile ID as its model and an IAM role. There is no environments API, no Skills API and no Files API. MCP servers are Amazon Bedrock AgentCore Gateways, identified by Amazon Resource Name (ARN) where the Claude API uses a URL.